Sending is the last step in handling a custom tool call in Claude Managed Agents (beta). The client first reads `evaluated_permission` on the call's event. It confirms the call before running the tool if the value is `ask`, and it neither runs nor answers the call if the value is `deny`. Once the tool has produced output, the Anthropic Java SDK delivers it as an event added to an `EventSendParams` builder and passed to `events().send`:

```java
var params = EventSendParams.builder()
    .addEvent(BetaManagedAgentsUserCustomToolResultEventParams.builder()
        .customToolUseId("sevt_abc123")
        .addTextContent("All 42 tests passed.")
        .build())
    .build();
client.beta().sessions().events().send(session.id(), params);
```